**I'd like to allow normal Claude API calls but withhold the beta permission from production roles. Which action do I leave out?**

There isn't one to leave out. Claude Platform on AWS has no separate IAM action for beta variants of a route. The action mapped to a route authorizes requests to that route with or without the `anthropic-beta` header.

For example, a production role holding `aws-external-anthropic:CreateBatchInference` may call `POST /v1/messages/batches`, and that same grant covers the call when it carries `anthropic-beta`. Likewise `CreateInference` covers `POST /v1/messages` in both forms. Withholding the action would remove the role's access to the route altogether, beta or not.